# Troubleshooting Create Bundle Domain

Create Bundle Domain is the beta Claude API endpoint that adds an allow or block network rule, called a Bundle Domain, to a Claude Tag Bundle. When a call fails, read `error.details.error_code` in the response body first. The endpoint can also return the API's general HTTP errors.

**The call timed out or returned a 5xx.** Send the same request again. If the first attempt did store the rule, the second returns HTTP 409.

**HTTP 409 with `domain_already_exists`.** The Bundle already has another Bundle Domain with the same `match` and `action`.

**HTTP 400 with `domain_limit_exceeded`.** The Bundle is full: it holds as many Bundle Domains as it can. Only a create call returns this code.

**Another HTTP 400.** The remaining codes with this status are:

- `bundle_attachment_not_supported`
- `bundle_on_call`
- `cmek_not_ruled_out`
- `cmek_operation_unsupported`
- `credential_host_restricted`

**HTTP 403.** The code is one of these, unless the failure is a general HTTP error:

- `api_key_scope_missing`
- `claude_tag_writes_not_enabled`
- `compliance_configuration_restricted`
- `organization_level_scoped_api_key_required`
- `remote_sessions_not_enabled`

**The call succeeded, but POST requests to the host stopped working.** This is a side effect of allowing a named host. By default, such a rule covers only `GET`, `HEAD` and `OPTIONS`, and it stops other methods that only the environment had allowed. An allow rule for a host that sessions write to should name the needed methods, such as `POST`, in `match.methods`.